A marketing director learns that a blog post was removed over an illustration, and after checking she suspects the complaining artist is right. She asks what doing nothing further would cost. In respond mode (`/ip-legal:takedown --respond`), the takedown skill of Anthropic's claude-for-legal ip-legal plugin presents this as Option A: comply and let the DMCA takedown stand. It fits when the sender is right or when the fight isn't worth it. The tradeoff is that the content stays down, which may affect SEO, accounts on platforms with strikes policies, and the livelihood of creators. The next step is to log the event, confirm there are no counter-notice deadline issues, and move on. Option A is one of four the skill lays out, and counsel confirms the recommendation before it is executed.